**I've set up a few CRM integrations before. I assume the Salesflare connector for Claude is read-only?**

That assumption is mistaken. The Salesflare connector for Claude can both read and write CRM data, so it can change records as well as retrieve them. There is a condition: it does so according to the permissions of the connected Salesflare user. What Claude can see or modify through the connector therefore depends on what that user's account is allowed to do in Salesflare. The write side shows up in the connector's tool list, which includes tools such as `create_contact` and `update_opportunity` alongside listing tools such as `list_contacts`.